**When someone on my team hits our gateway's spend limit, does Claude Code tell them anything useful?**

It does from Claude Code 2.1.225, which added gateway spend-limit support to the usage warning. The limit-reached message now states three things: the cap, the time at which it resets, and the message from the gateway's operator. One requirement sits on your side of the setup. The gateway itself has to be on 2.1.225 for this to work, so updating only your teammates' copies of Claude Code is not enough.